Lucía manages an architecture practice with Windows, macOS and Linux machines. The same local MCP server needs different arguments on Linux, and she does not want to maintain a separate configuration for each system.

Claude Desktop on 3P offers `platformOverrides` inside a `managedMcpServers` entry. It has three children: `win32` for Windows, `darwin` for macOS and `linux` for Linux. On that operating system, each setting listed there replaces the entry's own, and a setting left out keeps the entry's value.

```json
"args": ["--mode", "draft"],
"platformOverrides": {
  "linux": { "args": ["--mode", "draft", "--headless"] }
}
```

Lists and maps are replaced, not merged, so Lucía repeats `--mode` and `draft` in the Linux list. She checks each block carefully, because a mistake under any operating system drops the server on all of them. Older versions of the app ignore `platformOverrides` and use the entry's values.